**`coordinator` updates are whole-block writes**

`coordinator` is a type for an agent's `multiagent` block, the configuration for handing work to other agents in Claude Managed Agents (beta). Its presence turns an update into a full replacement. It makes no difference whether the stored block, the update or both have this type: the update becomes the new block, nothing from the old block is merged in, and each setting that the update leaves out takes its default value. Merging happens only when both sides are `multiagent_20261001`.